An auction house is moving its lot database to a new MCP server and wants to try it in a single session before touching the saved cataloguing agent. The developer's first idea was to clone the agent.

Claude Managed Agents (beta) offers agent configuration overrides, sent at session creation. They can replace the MCP servers of the agent that the session runs and of its `self` copies, which are the copies allowed by a `{"type": "self"}` entry in a `predefined_agents` list. Helpers referenced by ID are unaffected and keep their own servers.

One side effect applies if the override also changes an `inference_geo` pin, the inference geography set in an agent's `model`. The geography check then runs again: the agent and every listed agent must pin the same one or none at all, and a mismatch is rejected with a 400 validation error.